The Anthropic Java SDK is added to a build with `implementation("com.anthropic:anthropic-java:3.27.0")`. `AnthropicOkHttpClient.fromEnv()` produces a client, and `client.messages().create` sends a Messages API request assembled with `MessageCreateParams.builder()`. The reply is read with `message.content()`. Here the constant `Model.CLAUDE_OPUS_5_6` selects Claude Opus 5.6 as the model that answers:

```java
import com.anthropic.client.okhttp.AnthropicOkHttpClient;
import com.anthropic.models.messages.MessageCreateParams;
import com.anthropic.models.messages.Model;

static void main() {
    var client = AnthropicOkHttpClient.fromEnv();
    var message = client.messages().create(MessageCreateParams.builder()
        .model(Model.CLAUDE_OPUS_5_6)
        .maxTokens(1024)
        .addUserMessage("Hello, Claude")
        .build());
    IO.println(message.content());
}
```